`status.type` on an External Storage, the Admin API's record of your customer-owned bucket for Enterprise Frontier Safeguards (EFS, beta), matches a status under **Storage destinations** in the Claude Console:

| API | Console | Meaning |
| --- | --- | --- |
| `pending_configuration` | Needs setup | Registered, not yet activated. |
| `available` | Ready | Activated, and no workspace uses it. |
| `active` | Active | At least one workspace is set to use it. |
| `draining` | Draining | No workspace uses it now, but at least one did before. |

For `draining`, keep the bucket and Anthropic's access to it.